A high school chemistry teacher named Tomás is building quiz questions with Claude on a Sunday evening. He noticed a small "Approaching 5-hour limit" note earlier, kept working, and now he cannot send anything. The screen reads "5-hour limit reached - resets [time]," with an actual time filled in. He wants to know whether he should refresh the page or simply stop for now.

This is Claude's blocking usage limit error. It appears when a user hits the plan's limit within a five-hour session after the earlier warning has been shown. The message blocks further use, and the time it displays tells Tomás when he can use Claude again. He notes the reset time, grades a stack of lab reports in the meantime, and plans to finish the remaining quiz questions once that time arrives.